**A note to a new teammate on how we call Claude from Python**

Welcome aboard. You will notice that our background workers use `client.messages.stream()` from the Claude API Python SDK although nobody watches their output. That is deliberate: streaming is the recommended default. Calling `get_final_message()` hands back the whole response and brings timeout protection, and the worker never has to look at an individual event.

Our template is this:

```python
try:
    with client.messages.stream(
        model="claude-opus-5-6",
        max_tokens=64000,
        messages=[{"role": "user", "content": job_text}]
    ) as stream:
        result = stream.get_final_message()
except anthropic.APIConnectionError:
    print("\nConnection lost. Please retry.")
except anthropic.RateLimitError:
    print("\nRate limited. Please wait and retry.")
except anthropic.APIStatusError as e:
    print(f"\nAPI error: {e.status_code}")
```

`job_text` is the prompt for the job. Keep the `with` statement inside the `try`, and keep all three handlers. `anthropic.APIConnectionError` means the connection was lost and the request can be retried. `anthropic.RateLimitError` means we should wait before trying again. `anthropic.APIStatusError` exposes `status_code`, which is what we report.

Please resist stitching results together from events. The object in `result` already contains the text, any tool inputs and the usage, all assembled by the SDK.

When you add a new worker, choose timeouts that suit what it does. Setting timeouts appropriate for the application is a best practice for streaming code, and the right values depend on the job, so bring your proposal to review along with the reasoning.